When a customer sends a new revision of a part that a plant has already built, the old revision's routing and actuals count as history for step 6 of the claude-for-manufacturing quoting chain, not as a model to modify. The new drawing supplies the geometry. The CAD vault is invisible at intake, which is why the `rfq-to-quote` skill may reclassify the line at step 7, stating that it did so, should a prior model appear later. On the intake form such a line gets `geometry_path` `C2` (built from the drawing) rather than `B` (adapted from a different part's model).